**Q: I assumed Uber's security people only picked up Claude once Claude Code came out. Is that right?**

No, the work began earlier. The security team led by Philip Martin, Uber's Chief Information Security Officer, started working with Claude on threat modeling before Claude Code existed. At that stage the team assembled the context by hand. According to Anthropic's interview with Martin, published October 13, 2026, the process had changed by then: with Claude Fable, Claude gathered that context itself. It drew on three kinds of material to do so, namely code, design docs and ticket history.